A domain match on Anthropic's zero data retention (ZDR) eligibility list makes a customer ("end customer") of a Claude Platform company eligible only when the legal name on the list is the company that has the agreement with it. Otherwise the customer isn't eligible through the list. A match on legal name alone counts once the company verifies that it's the business holding the agreement. No match means not eligible through the list. Unmatched end customers can be assessed with any criteria Anthropic approved in writing, and should be rechecked when a new list version appears.